Beatriz downloaded a colleague's Slides deck as a bundle to keep with her architecture firm's project files. The app that displays the deck wasn't in it, and she wondered whether the transfer had failed.

The `omitted_files` list in the archive's index, `files.json`, answers this. In a ZIP from the Compliance API's Artifact version download (`multi_file_format=zip`), it gives each left-out file's `original_path`, `sha256`, `size_bytes` and `mime_type`.

Some Artifacts are made from an Artifact type, which is itself an Artifact and holds files shared by everything made from it, such as the app that displays every Slides deck. Those shared files can be left out when an organization other than the Artifact's owns the type, as Anthropic does for its built-in types, or when the type has access rules the API does not recognize. Any other file the version points to in another Artifact can also be left out.